**Organization eligibility errors in the Claude Enterprise Admin API**

The spend limit and spend limit increase request endpoints of the Claude Enterprise Admin API, which is in public beta, check two conditions about the calling organization. If it isn't on an Enterprise plan, they return 400 "this endpoint is not supported for this organization type". If usage credit billing isn't enabled, they return 400 "overage billing is not enabled for this organization". The Primary Owner can enable usage credits under Billing settings in Claude.